"Finish setting up" appears in Claude to people who can edit a design system moved from standalone Claude Design (claude.ai/design). It asks Claude to reorganize the design system's files so that sections can be previewed and edited. The action can't be undone, and custom navigation or interactive pages may not come back as they were. Download a copy from the standalone version before using it.